Organization Admin is the role that qualifies someone to apply for Enterprise Frontier Safeguards (EFS, in beta) on Claude Platform. The applicant must hold it in the organization that applies and also in every organization already linked to that one in the Verification Portal, Anthropic's site for applying to programs. An individual account can't apply. The applicant's sign-in must use a work email address on the company's domain.